**Which extra headers a batch lookup accepts**

Marta maintains a small hand-written HTTP client for a publishing company, with no SDK. She is adding a function that checks on bulk jobs sent to Claude, and she wants to know which Anthropic-specific headers the function should let callers set.

For the Claude API's Retrieve a Message Batch endpoint, `GET /v1/messages/batches/{message_batch_id}`, there are two such headers. Both are strings and both are optional: `anthropic-version` and `anthropic-workspace-id`. Marta can make each an optional argument. A typical call sets the version header alongside the authorization header:

```bash
curl https://api.anthropic.com/v1/messages/batches/$MESSAGE_BATCH_ID \
    -H 'anthropic-version: 2026-10-21' \
    -H "Authorization: Bearer $ANTHROPIC_API_KEY"
```

The example call for Claude Platform on AWS also sends `anthropic-workspace-id`.